An IT administrator at a training company has been asked to prepare build machines for a team writing a Zoom meeting application in C++. Some candidates are desktops, one is a server, and he needs to know which of them qualify.

The Meeting SDK Windows reference in the Zoom plugin, a partner-built Claude plugin kept in Anthropic's knowledge-work-plugins repository, lists four requirements for the Zoom Meeting SDK on Windows:

- **OS**: Windows 10 or later, or Windows Server 2016+
- **Architecture**: x86 (32-bit) and x64 (64-bit)
- **IDE**: Visual Studio 2019, 2022, or later
- **C++ standard**: C++11 or later

By that list, a server running Windows Server 2016 qualifies, and so does a Windows 10 desktop, with either a 32-bit or a 64-bit target. A machine whose Visual Studio predates 2019 falls short of the listed versions and would need a newer one.